# Decision guide: memory tool, context editing or compaction?

A long-running Claude agent accumulates more context than it can keep in view. Claude Platform offers three features that address this, and the memory tool can be paired with either of the other two.

| Feature | What it does | Where it acts |
| --- | --- | --- |
| Memory tool | Stores files under `/memories` that persist between sessions | Client-side, in storage you control |
| Context editing | Clears specific tool results | On the client |
| Compaction | Automatically summarizes the whole conversation as it nears the context window limit | On the server |

**If particular tool results are the clutter,** context editing is the targeted option, and it works alongside memory to manage a long conversation.

**If the whole conversation is approaching the limit,** compaction condenses it into a summary.

**If the agent runs for a long time,** consider compaction and memory together. Compaction holds the active context to a small size with no client-side bookkeeping. Memory retains the information that has to outlast summarization.

**If a software project stretches over several agent sessions,** plan the memory files deliberately instead of letting them appear ad hoc during the work. Memory then serves as a recovery mechanism, and every new session picks up from the state its predecessor recorded.

Model choice does not restrict the memory part of this decision, because the memory tool is available on every model. It is also eligible for HIPAA readiness and for zero data retention, where restrictions apply to Covered Models.